# Tracing one `web_fetch` call through a chain of agents

This walkthrough uses a multiagent session in Claude Managed Agents (beta, header `managed-agents-2026-04-01`). Agent S is the agent that the session runs. Agents A and B are in the `predefined_agents` list of `subagents`, and A called B. Their `web_fetch` settings are:

| Agent | `allowed_domains` | `max_content_tokens` |
| --- | --- | --- |
| S | `example.com`, `example.net` | 50000 |
| A | `example.com` | 20000 |
| B | `docs.example.com`, `example.net` | not set |

`allowed_domains` lists the only hosts the tool can reach, and each entry covers its subdomains. `max_content_tokens` caps the fetched content placed in context.

**Which lists bind B's thread?** All three at once: B's own, those of its caller A, and the current lists of S.

**Fetching `docs.example.com`.** B names it directly. A and S both cover it through `example.com`. Every list agrees, so the host is reachable.

**Fetching `example.net`.** B and S allow it, but A does not. One missing list is enough, and the call returns an error result with the code `url_not_allowed`.

**Fetching `api.example.com`.** A and S cover it, but `docs.example.com` in B's list does not. The call fails in the same way.

**How much content is included?** The token cap follows another rule, because `max_content_tokens` values are not combined. B's own configuration has no value, so the thread uses the caller's 20000. Had A left it unset as well, the current 50000 of S would apply. Had B set a value, that value would be used. `user_location`, which localizes `web_search` results, resolves in the same order.